**Blocking no-ask approval for changes in connected apps**

To keep people from letting Claude make changes in other apps without asking, an admin can remove that choice for any action that could change something. The restriction covers chats and Cowork. Claude reaches other apps through connectors, and the option being turned off is called "Always allow". Anthropic shipped the control in the week of December 7–11, 2026, for organizations on Claude Desktop on third-party (3P), meaning Claude runs through their chosen provider.